**Why an older Claude Code lost its limits after a display change**

Tomas administers developer laptops. One engineer reports that, on an older Claude Code install, a session started with a limited tool list came back without that limit after he changed to the fullscreen display.

This matches how `/tui` behaved before Claude Code v2.1.234. The command switches renderers (`/tui fullscreen` or `/tui default`) by restarting the process, and some restrictions, such as a `--tools` allowlist, aren't passed to the new process. Before v2.1.234, Claude Code restarted anyway, and the relaunched session ran without those restrictions.

From v2.1.234 on, Claude Code refuses instead. It shows `Cannot switch renderers in this session`, names the restrictions in parentheses and changes nothing. Tomas can therefore treat the report as expected on versions before v2.1.234, where a renderer switch could drop a session's restrictions.